A small agency pays for a Team plan, and one designer-developer does most of his work in a browser at claude.ai/code. He watched a colleague speak to Claude during a desktop coding session and wants to know whether his plan and his browser setup allow the same thing.

They can. Voice calls in Claude Code are a public beta offered on the Pro, Max, Ultra, and Team plans, so the agency's plan is covered. The calls aren't limited to the **Code** tab of the Claude Desktop app. If a cloud session at claude.ai/code displays the **Talk to Claude** button (five vertical bars, tallest in the middle), clicking it opens a call there as well. Claude speaks its answers and relays his requests to the session, while permission prompts and plan approvals still need an on-screen answer.